Three endpoints that a subagent always calls back to back count as a single tool once that subagent is folded, because tools should follow the user's goal rather than the API layout. An API that two subagents both wrap is given to the main agent just once, and each tool hands back its data raw so no other model's summary stands in between. These are recommendations from the fold step of Anthropic's single-agent-loop-kit.